Four of five smoke tests are green for a container-image scanner that explains its findings with Claude Mythos 5.2. The red one is the Amazon deployment. Every test reads the model name from a single shared setting, `claude-mythos-5-2`.

That shared setting holds the wrong value for Amazon. Amazon Bedrock (bedrock-runtime) identifies Claude Mythos 5.2 with a prefixed model ID:

```
global.anthropic.claude-mythos-5-2
```

The plain `claude-mythos-5-2` belongs to the other four platforms: the Claude API, Microsoft Foundry, Claude Models on Google Cloud (Google managed) and Claude Models on Google Cloud (Anthropic managed). The developer keeps the plain string as the default and overrides it with the prefixed one for Bedrock alone. The right ID does not replace eligibility. On Bedrock, as elsewhere, Claude Mythos 5.2 is available only to organizations verified through Anthropic's verification programs.